**Access review: who can reach what in a Terraform-managed Claude setup**

Use these questions to audit a repository built on the beta `anthropics/anthropic` Terraform provider.

**Who belongs to each workspace?** Search for the organization types. `anthropic_workspace` defines a workspace and `anthropic_workspace_member` its members. `anthropic_service_account` defines a service account, and `anthropic_workspace_service_account` places it in a workspace. Also list any `anthropic_federation_issuer`, `anthropic_federation_rule`, `anthropic_federation_rule_workspace` and `anthropic_external_key` resources. All of these need an organization-level credential, and an Admin API key covers only workspaces, workspace members and external keys among them.

**Which resources put text into state?** Terraform state holds system prompts, memory content and inline skill files in plain text. To find agents and memory, search both sets of names. Claude Managed Agents uses `anthropic_beta_agent`, `anthropic_beta_memory_store` and `anthropic_beta_memory`. Managed Agents on Amazon Bedrock uses `anthropic_beta_bedrock_agent`, `anthropic_beta_bedrock_memory_store` and `anthropic_beta_bedrock_memory`. A search for one set misses the other.

**Who can read the state?** The backend should be encrypted and access-controlled. Compare its reader list with the people who should see those prompts, memories and skill files.

**How do secrets arrive?** For each secret, confirm three things: it is assigned to a write-only argument (the name ends in `_wo`), its value comes from a variable declared with `ephemeral = true`, and the matching `_wo_version` is set. Write-only secrets require Terraform 1.11 or later. To verify a past rotation, check that `_wo_version` changed, because that change is what sends a new value.

**Is a key or token in the provider block?** Move it out, since a saved plan would hold it.